**`<my_code>` and `<docs>` tags for debugging prompts**

The XML tags `<my_code>` and `<docs>` are custom names that split a Claude debugging prompt into two clearly marked parts. The first holds the code that needs debugging, and the second holds the documentation that should guide the work. A Python example:

```
<my_code>
from datavortex import Pipeline, DataSource

def process_data(input_file, output_file):
    pipeline = Pipeline()
    source = DataSource.from_csv(input_file)
</my_code>

<docs>
# Creating a data source from data vortex
csv_source = DataSource.from_csv("data.csv")
</docs>
```

With these tags, Claude can easily tell the buggy code from the reference material.